**Reversibility as a criterion for dedicated tools**

Reversibility is often a good criterion for deciding which actions need a security boundary in an agent harness, according to Anthropic's article on agent harness design. Actions that require such a boundary are natural candidates for dedicated tools, meaning action-specific tools with typed arguments that the harness can gate. The article's example is external API calls: these are hard to reverse, and they can be gated by user confirmation.